An office manager at an architecture firm on a Claude Team plan gets the same question from several colleagues: will Claude work with the apps on their Android phones, or does that need a different subscription?

No plan change is needed for most of it. Using Claude with Android apps is supported on all Claude plans, and it works with both native and third-party apps, including messaging, email, calendar, alarms, timers, location services and maps.

Two exceptions affect her colleagues. First, members of Team or Enterprise plans can't access the location tool at this time. Second, reading health data through Health Connect, Android's platform for health and fitness data, is in beta on Pro, Max and Ultra plans only, and it also requires Android 14 or later and is limited to users in the US. Her colleagues can still have Claude draft emails, manage calendars and set timers.